The prospect-intake skill in Anthropic's Claude for Financial Advisors plugin lists two kinds of trigger. The first is a direct request: "prospect intake", "/prospect-intake", "new prospect intake", "clean up [prospect]'s statements", "process [prospect]'s files" or "what to expect note for [prospect]". The second is the way an advisor brings up a new prospect before any file exists: "I met with a potential client/customer", "[name] is interested in becoming a client", "I have a new prospect" or "how should I proceed with [name]".